Someone who wants to know which marketing email addresses officially belong to Anthropic can check an article in the Claude Help Center. A person looking for information on investment scams, or on sales of Anthropic stock that are unauthorized, can read a different article on the same site. The collection that holds both of them is named "Privacy and legal".